**`permissionDecisionReason` in Claude Code `PreToolUse` hooks**

`permissionDecisionReason` is the explanation a Claude Code `PreToolUse` hook attaches to its `permissionDecision`, and its audience depends on that decision. With `"deny"`, Claude sees it. With `"ask"`, it can appear to the user in the permission prompt; if Claude Code denies the call in a non-interactive `-p` run where nobody can answer that prompt, Claude reads the reason instead. With `"allow"` or `"defer"`, the text goes only to the debug log.

```json
{
  "hookSpecificOutput": {
    "hookEventName": "PreToolUse",
    "permissionDecision": "deny",
    "permissionDecisionReason": "My reason here"
  }
}
```